# Error entry: "`resources` are not supported with self-hosted environments"

**Applies to:** Claude Managed Agents (beta), for sessions and scheduled deployments that target a `self_hosted` environment, meaning one where your own worker process executes the agent's tool calls.

**What you see:** a 400 response with this message.

```text
Environment env_... is a self-hosted environment. `resources` are not supported with self-hosted environments.
```

**What it means:** the session includes a `file` or `github_repository` resource. The wording is broader than the actual rule. It speaks of `resources` in general and never says which type caused the rejection, yet one type is accepted: `memory_store`.

| Resource type | On a self-hosted environment |
| --- | --- |
| `memory_store` | Supported |
| `file` | Rejected with a 400 error |
| `github_repository` | Rejected with a 400 error |

**Fix:** remove every `file` and `github_repository` resource. To check that the environment itself accepts work, create a session with only the agent and environment IDs, then send it a task. With the Python SDK on the Claude API:

```python
session = client.beta.sessions.create(
    agent=agent_id,
    environment_id=environment_id,
)

client.beta.sessions.events.send(
    session.id,
    events=[
        {
            "type": "user.message",
            "content": [{"type": "text", "text": "List the files in your working directory."}],
        },
    ],
)
```

The first call targets the self-hosted environment, and the second delivers the task as a `user.message` event.

**If the agent needed those inputs:** stage files for the session. Staging is how a self-hosted session receives input files of its own.

**What won't help:** moving the job to a scheduled deployment. When a scheduled deployment points at a self-hosted environment, it is held to the identical rule, so `memory_store` remains the only supported resource type.